Auto mode is a Claude Code permission mode that lets Claude make permission decisions on your behalf. Classifiers evaluate each action before it runs. Safe operations are auto-approved, while risky ones still get flagged. Pressing Shift+Tab switches between permission modes, and you can do so at any time during a session.